How was Claude Opus 4.8 evaluated for safety, and what was decided about deploying it? Anthropic answers both questions in one document written for that model version, called a system card. A developer who uses `claude-opus-4-8` and wants those evaluations and decisions can find them in the Claude Opus 4.8 system card at https://www.anthropic.com/claude-opus-4-8-system-card.